**Where the HubSpot token is added to Claude Tag's requests**

Calls that Claude Tag makes to HubSpot's HTTP API need the private app token saved with the HubSpot connector. That token is not injected inside the sandbox. Injection takes place outside it, at the network boundary, and the part of Claude Tag responsible for this step is called the Agent Proxy.